If you want Claude to reach one of your tools in a one-to-one Slack DM through Claude Tag, searching Slack for a connector setting won't help, because Slack doesn't have any. A DM session runs on your own claude.ai account and so picks up the tools connected to that account. Those are your personal connectors, and the list of them is at `claude.ai/customize/connectors/yours`.